**Q: How does grant-rfp-writer index old proposals?**

Each past submission gets the same set of fields. The grant-rfp-writer skill in Anthropic's Small Business plugin gathers an organization's earlier applications and proposals, won and lost, and indexes every one by funder or agency, opportunity title and number, date, amount requested and outcome. The final field is the score or debrief, which is recorded if there was one. These submissions get this treatment because the skill regards them as the single most valuable input to every future draft.